Dmitri, a backend engineer, is alarmed to find a long log file for a local server he runs with Claude Desktop. Knowing that it captures the program's error stream, he assumes every line marks something broken.

That assumption doesn't hold. In Claude Desktop's log directory, a file named `mcp-server-SERVERNAME.log` collects the stderr output of the Model Context Protocol (MCP) server whose name replaces SERVERNAME. Stdio servers may send all of their logging to stderr, so such a file can hold routine messages as well as errors. Dmitri has to read the lines to tell which are which.

On his Linux machine the directory is `~/.config/Claude/logs`. It is `~/Library/Logs/Claude` on macOS and `%APPDATA%\Claude\logs` on Windows. General logging about MCP connections and their failures goes to a separate file in that directory, `mcp.log`.